The cache read rate in Claude Platform prompt caching falls into three tiers, each a percentage of a model's own base input price. Claude Sonnet 5 is among the models at 10%. Claude Opus 5.6, Claude Opus 5.5, Claude Sonnet 5.6 and Claude Sonnet 5.5 are at 5%. The lowest tier, 2.5%, covers Claude Fable 5.2, Claude Fable 5.1, Claude Mythos 5.2 and Claude Mythos 5.1. No single percentage holds for every model.